# Troubleshooting: validating a marketplace archive returns 400 or 403

**Applies to:** `POST /v1/organizations/plugin_marketplaces/validate_archive`, the Validate Plugin Marketplace Archive endpoint of Anthropic's Plugins API. It checks whether an uploaded `.zip` of a plugin marketplace would synchronize into claude.ai. The API serves Claude Enterprise organizations only, and it is unavailable to Claude Platform (Claude Console) organizations and to organizations with HIPAA readiness enabled.

**Symptom:** the call returns an HTTP error status in place of a validation report.

**First step:** open the response body and read `error.details.error_code`. The endpoint's own error codes appear at that path. There are two of them:

| `error.details.error_code` | HTTP status |
|---|---|
| `unsupported_charset` | 400 |
| `sandbox_egress_restricted` | 403 |

**If the status is 400:** do not assume that the code is `unsupported_charset`. This endpoint also answers 400 when the file part has no filename, when a second archive part is sent, or when the form contains any field other than `archive`. Reading the body tells you whether `unsupported_charset` is the error you received.

**If the status is 403:** look for `sandbox_egress_restricted` at the same path before drawing a conclusion from the status alone.

**If neither code is present:** like any method of the API, this one can return the general HTTP errors in addition to its two specific codes, so error handling needs a fallback branch. An archive larger than 32 MB is rejected with a 413.

**What this symptom does not cover:** an archive that cannot be read as a marketplace is reported and not refused. That case comes back as a report with `valid: false`.